An `anthropic_beta_claude_tag_slack_channel` resource in Anthropic's Terraform provider can be edited, released, or destroyed, and each has a different result. Editing its `settings` to `enabled = false` turns Claude off in the Slack channel while the resource stays. Swapping it for a `removed` block with `destroy = false` ends Terraform's management and leaves the channel in Claude Tag. Destroying it removes the channel from Claude Tag and irreversibly deletes the settings, sessions, memory, and other Claude Tag data. The underlying Claude Tag API is a beta for Claude Enterprise organizations only.

```hcl
removed {
  from = anthropic_beta_claude_tag_slack_channel.incidents

  lifecycle {
    destroy = false
  }
}
```